**`allowManagedDomainsOnly` and the Claude Code network warning**

`allowManagedDomainsOnly` is the sandbox network lock that managed settings can set in Claude Code. While it is set, `allowedDomains` entries in other settings files don't apply, and both `/status` and `claude doctor` report this. The warning names `sandbox.network.allowedDomains` and `allowManagedDomainsOnly`, identifies the file whose entries are ignored, and includes the text `only allowed domains (and WebFetch domain rules) from managed settings are honored`.